**Which version are members getting right now? Reading one plugin**

After a release step finishes, a deployment job often needs to confirm the state of one plugin without paging through the whole inventory. In the Claude Enterprise Plugins API, a single record comes from `GET /v1/organizations/plugins/{plugin_id}`. Read access is enough: the Enterprise Admin API key needs `read:plugins`. With the Python SDK the method is `retrieve`:

```python
client = anthropic.Anthropic()

plugin = client.organization.plugins.retrieve("plugin_01Hq3vX8kZcN2mB7pR4tY9wL")

print(f"served_version_id: {plugin.served_version_id}")
```